**I know MMLU. How does Global-MMLU relate, and were Claude's multilingual scores few-shot?**

Global-MMLU takes the MMLU (Massive Multitask Language Understanding) test set and extends it to 42 languages. Anthropic's published multilingual numbers for Claude Fable 5.2, Claude Opus 5.6, Claude Sonnet 5.6 and Claude Haiku 5.5 come from it, and they are zero-shot rather than few-shot, meaning no worked examples were supplied.

Every score was produced with adaptive thinking at the `max` effort level. Questions that safety classifiers blocked, and questions that went unanswered, are left out of the scoring; for any single score, at most 1.7 percent of the questions are excluded. Each published figure is expressed as a percentage of the same model's English score.